**Q: A one-line trait in a table seems too thin for a writer to act on. Does the Brand Voice plugin expand on each trait and back it up?**

It does. In the guideline template of Tribe AI's Brand Voice plugin for Claude Cowork, a "We Are / We Are Not" table pairs each voice attribute with its opposite, and a Voice Attributes Detail block then expands every "We Are" attribute with five fields:

- **What it means**: a detailed description.
- **How it shows up**: specific behaviors in content.
- **What to avoid**: the "We Are Not" counterpart, written out more fully.
- **Evidence**: a source quote or pattern, with a citation.
- **Confidence**: High, Medium or Low.

The block repeats for each attribute, so every trait carries its own citation and confidence rating.